The `wage-hour-qa` skill, part of the employment-legal plugin in Anthropic's claude-for-legal GitHub repository, does not track when one of its answers changes. If thresholds index or the law shifts after an answer has been given, that answer goes stale. The user needs to ask the question again to get the current rule, which the skill states as "Re-ask for current."